The `root-cause-capa` skill in Anthropic's Claude for Manufacturing plugin never sends the customer-facing pack. It has Claude draft the pack and hand it to a person, and nothing customer-facing leaves without review of the redaction diff, the record of what was removed from the internal report. That review is the closing gate of the plugin's Chain 2. The investigation also writes nothing back to any system of record; the 8D, the eight-discipline corrective action report, is a document that the quality owner files.